A trial lawyer's case rests on the client having acted in good faith, but the narrative he has outlined for the facts makes the client look calculating.

The brief-section-drafter skill in Anthropic's claude-for-legal GitHub repository includes a theory check before any writing. It asks what the brief section needs to accomplish for the case theory. A statement of facts should frame the story so the theory is the natural reading. An argument should connect the law to the facts in a way that supports the theory.

When the planned draft would contradict the theory, the skill tells Claude to stop. Either the theory is wrong or the approach to that part of the brief is wrong, and the instruction is: "Flag it, don't paper over it." The lawyer gets the conflict raised before drafting rather than a narrative that hides it.